Rafael keeps choosing the wrong entry when he changes models in Claude Code. He lands on a name ending in `[1m]`, gets `Usage credits required for 1M context`, and has to switch back. He has even taped a reminder to his monitor.

The `[1m]` entries are variants with the 1M-token extended context window, and his plan includes that window only through usage credits. Since he never intends to use them, he can take them out of the list with an environment variable:

```text
CLAUDE_CODE_DISABLE_1M_CONTEXT=1
```

With `CLAUDE_CODE_DISABLE_1M_CONTEXT` set to `1`, Claude Code removes the 1M variants from the model picker entirely. When Rafael runs `/model`, those variants are no longer there to select by accident.